When a user approves a Claude application's sign-in from a browser, the application becomes linked to their Claude for Government account, and the resulting session is described as device pairing. Authenticating through the agency's identity provider produces a single sign-on session instead. Following a one-time link delivered to the inbox produces an email link session, a method restricted to tenant administrators and Primary Owners. These are some of the sign-in methods that the web portal's **Sessions** tab can report.